A small team benchmarks several Claude models on tricky warehouse packing questions by sending one identical Claude API request and swapping only the model name. Some models return a thinking block, the content block for Claude's reasoning, while one never does. The shared request leaves out the `thinking` parameter, and defaults differ. Claude 5 and later models think by default, but on some models thinking is off until the request sets `thinking`. The team should look up whether the silent model is one of those and, if so, set `thinking` in its requests. A missing block has other causes too. The most likely one overall is adaptive thinking, where Claude skips thinking on a request that it can answer directly, so occasional gaps can remain after the change.